Get User, the Claude API endpoint `GET /v1/organizations/users/{user_id}` for retrieving an organization member, shows concrete values in its example response. There, `type` is `"user"` and `role` is `"admin"`. The `id` begins with the prefix `user_` and reads `"user_01WxYzAbCdEfGhJkMnPqRsTu"`, while `added_at` holds a timestamp, `"2024-10-30T23:58:27.427722Z"`. These values belong to one sample member.